When the Claude API adds a member to a Workspace, the URL decides which Workspace is the target. The Workspace's ID sits between `workspaces/` and `/members`, while the JSON body carries only the user and the role:

```
POST https://api.anthropic.com/v1/organizations/workspaces/wrkspc_01AbCdEfGhJkLmNpQrStUvWx/members
```

That segment of the Create Workspace Member path is the string path parameter called `workspace_id`.